Icons, shared knowledge notes, shared themes, slide templates and themes are the five things covered by listing tools in one Claude marketplace presentation connector. The corresponding tool names are `list_icons`, `list_shared_knowledge_notes`, `list_shared_themes`, `list_slide_templates` and `list_themes`. The connector that offers them is Beautiful.ai MCP, from Beautiful.ai.